Two routes are open once a device or drug has been registered for protocol development: running Step 1, called Research Similar Protocols, or running the full orchestrated workflow of the main skill. Claude presents both in a closing message that also confirms the intervention name, states whether it is a Device or a Drug, and gives the saved path `waypoints/intervention_metadata.json`. This message is the confirmation that finishes initialization in the clinical-trial-protocol skill, found in Anthropic's anthropics/healthcare repository on GitHub.